Skills, the on-demand instruction documents that Claude can load at runtime, are highly customizable, according to Anthropic's November 12, 2025 article "Improving frontend design through Skills." A team can write its own Skill and encode in it a company's design system, specific component patterns or industry-specific UI conventions. Anthropic says that doing so produces a reusable asset for the entire development team, and that the Skill becomes organizational knowledge that persists, scales and keeps quality consistent across projects.